The Compliance API covers organization data for Claude Enterprise as well as activity. It can enumerate linked organizations, members, roles, and directory groups, and it can read each organization's effective settings, meaning the settings in force there. It can also get changes on the Security posture page into your SIEM and other security tools.